# Worked Example: A Bench Scientist Sets Up Context for Claude

Noor is a bench scientist who has never used AI and is tired of the idea of describing her research at the start of each chat. She enrolls in "AI Fluency for Scientists (beta)" on Claude Academy, a course for working life scientists in bench, computational or clinical roles that assumes no AI experience. Its 40 lessons total 3 hours and run 2 to 7 minutes apiece, so she fits a few between experiments. Most are hands-on exercises in Claude, and she notes that no completion badge is awarded.

Of the three things learners build, the workspace where Claude already knows her research is her first interest. The other two are an agent that reports weekly on new papers it finds in her field, and a benchmark of five tasks that reveals whether a new model does her work better.

Her first thought is to put everything into global instructions, which are standing instructions she writes and Claude has in every chat. The course names three options that are more flexible than that: Claude's memory, a skill, and a folder with files Claude can reference. Noor's background notes matter only for certain conversations, so she picks the folder.

She would like it to live with a third-party cloud provider but does not know how to make the connection. She asks Claude directly:

> Give me a step-by-step guide on how to connect this folder to my cloud provider.

She follows the steps and continues the conversation until Claude has set up her folders.